Moving a production agent to a newer model does not have to be a project of its own. It can be handled as a routine change, on the condition that the agent already has an eval suite for scoring it on test cases. This is the position of Anthropic's forward deployed engineers, given in the maintenance step of their enterprise agent playbook and described in Abby Sticha's article "How Anthropic's engineers turn ideas into AI agents."